# How to turn off memory for everyone in Claude Desktop on 3P

Claude Desktop on third-party (3P) is the deployment mode that uses your organization's configured inference provider and keeps conversations and settings on the device. Its memory is a set of short Markdown notes about a user's working preferences, project context, and corrections. An administrator can turn this memory off for all users.

**1. Check app versions.** The setting requires Claude Desktop 19.9903.0 or later. A device on an earlier version leaves memory on.

**2. Add the entry.** There are two ways to do it:

- Add this value to the `disabledBuiltinTools` configuration key:

```
mcp__memory
```

- Turn off the **Memory** switch under **Capabilities**, which adds the same entry for you. The switch is in the Enterprise Admin Console. In Claude Desktop 20.3155.0 or later, it is also in the in-app configuration window.

**3. Know the scope.** With the entry applied, Claude stops both reading and saving notes in tasks, chats, and scheduled tasks, whether or not they belong to a project. Code sessions are the exception: the memory that Claude Code keeps there isn't covered.

**4. Verify on a user's device.** Open **Settings > Your Claude**. The **Use memory in sessions** toggle is off and locked, and it carries the line "Your organization manages this setting." The **Claude's memory** page lists no notes.

**5. Reverse it if needed.** An empty list doesn't mean that anything was erased. The notes remain on the device, and Claude uses them again after you remove the entry.